**An allowlist of block types that leaves a turn incomplete**

Some agent code copies only the content types it recognizes, for example `text`, `tool_use`, and `thinking`, when it rebuilds Claude's message for the next Claude API request. In a tool loop with thinking, that allowlist omits one type and makes the assistant turn incomplete, so the API can answer with a 400 error. The omitted type is `redacted_thinking`. Related mistakes get a 400 too: rewriting a thinking block, moving it to another position, or removing part of a run of thinking blocks.